**One conversation, some turns with tools and some without**

Picture a chat with Claude Opus 5.6 through the Claude API, with a `get_weather` tool attached. The user says hello and gets plain text. A question about today's weather in San Francisco produces a tool call, since it fits the tool's described capability and nothing in context answers it. A request for a poem, or a question about stable knowledge, gets a direct response. This turn-by-turn judgment is what the default `tool_choice`, `{"type": "auto"}`, produces.